A graded memo is due Friday, and Jin, a first-year student, is tempted to run his draft past the assistant he uses for drilling. He isn't sure whether that crosses a line.

The law-student plugin in Anthropic's claude-for-legal repository raises this during setup. When a user identifies as a law student or a recent graduate studying for the bar, the cold-start-interview skill tells Claude to say once: "Check your school's honor code and your professor's AI policy before using this on any graded work."

The skill's stated reason is that most schools distinguish study tools, which are fine, from help with exams or graded papers, which is often restricted or prohibited. It describes the plugin as built for study, meaning drilling, outlining, IRAC practice and exam forecasting, and not for producing work to turn in. Its advice for Jin's uncertainty is short: "When in doubt, ask."